How much warning should a small team plan around? The lone developer of a parish newsletter summarizer is budgeting time for future model swaps on the Claude API and looks to a past case for a realistic figure.

On September 4, 2024, Anthropic notified developers using Claude 1 and Claude Instant models that those models would be retired. The retirement came on November 6, 2024, about two months after the notice. It covered `claude-1.0` through `claude-1.3` and `claude-instant-1.0` through `claude-instant-1.2`, whose recommended replacement is `claude-haiku-4-5-20251001`.

That gap is in line with Anthropic's policy of at least 60 days' notice before it retires a publicly released model. Anthropic announces a retirement on its model deprecations page and emails customers with active deployments of that model on the Claude API. The developer should plan to test and switch within such a window, because requests to a retired model fail.